A renovation quoting app running on Claude Sonnet 5.6 asks for bare numbers. It sends the customer's question, then appends a `role: "system"` message with the price list right after it. Some totals come back wrong.

Placement is a known factor here. On Claude Sonnet 5.6, when a question asks only for the result of a calculation, a mid-conversation system message containing instructions or reference text directly after the question can lead to an incorrect answer.

The remedy in the Claude Messages API is to move that text ahead of the question, inside the same user message, and drop the trailing system message:

```json
{
  "role": "user",
  "content": "Price list: tiles cost 24 per square meter; grout costs 3 per square meter.\n\nWhat is the total for 18 square meters of tiles and grout? Give only the number."
}
```